Anthropic's Claude SMB Tour, a series of free workshops for small businesses, used the same format at each stop. AI fluency training was paired with a hands-on Claude Cowork session, in which roughly 100 business owners opened their laptops and automated something real in their business. Lina Ochman of Anthropic reported on September 10, 2026 that more than 1,000 owners and operators came through in total.